A short-lived token obtained through WIF can take the place of a stored key when an automated job manages a Claude Console organization's IP allowlist with the Admin API (beta). The option applies when the job's platform has an identity provider. For keys that you do keep, limit who holds them: put them in a secrets manager, and delete each one once it's no longer used, including Console Admin API keys created before you started using these endpoints. In Claude Enterprise, `read:ip_allowlist` is the scope to give tools that only read the list.